**What is `replayed: true` on a stream delta telling me to do?**

It's a display hint in Resumable Messages streams (a Claude API beta). When a delta has `replayed: true` and you've already shown that output, leave it off the screen. That stops the same output from appearing twice.

The flag changes nothing about how you assemble content: the block is built from every delta, whether it's marked replayed or not. So make two separate decisions for each delta:

1. Always add it to the block that you're building.
2. Show it, unless it has `replayed: true` and that output was already displayed.

The skip depends on having shown the output before, so the flag alone isn't a reason to hide a delta.